# Privacy Masking in Zoom Cobrowse Support Sessions

When a support agent views a customer's form through the Zoom Cobrowse SDK, some fields should stay hidden. The customer support co-browsing guide in the partner-built Zoom plugin (`anthropics/knowledge-work-plugins`) handles this with privacy masking, configured through a settings object named `piiMask`.

```javascript
const settings = {
  piiMask: {
    maskType: "custom_input",
    maskCssSelectors: ".pii-mask, .sensitive, [data-private]",
    maskHTMLAttributes: "data-private=true"
  }
};
```

Three properties appear here: the mask type `"custom_input"`, a list of CSS selectors and an HTML attribute value. According to the guide, the masked data covers Social Security numbers, credit card numbers, bank account numbers, passwords and any field with the `.pii-mask` class.

The guide's insurance application scenario shows masking in use. A customer clicks "Get Help" on the form page, and a PIN is generated and displayed. After the customer calls support and shares that PIN, the agent enters it and sees the form. The agent highlights the next field with an annotation, a visual mark on the page, while sensitive fields such as the SSN and medical information remain masked.

For GDPR/CCPA-compliant data handling, the guide offers a second example that places masking beside two other settings:

```javascript
const privacySettings = {
  piiMask: {
    maskType: "custom_input",
    maskCssSelectors: ".pii-mask"
  },
  sessionRecording: false,  // Don't record sessions
  dataRetention: "24h"      // Auto-delete session logs
};
```

In this version only `.pii-mask` is listed as a selector, sessions are not recorded, and the `"24h"` retention value auto-deletes session logs.